**Why does the advice from my `claude-opus-5-6` advisor in Managed Agents come through as just "redacted"?**

Visibility is a policy of the advisor model, the model your agent consults for guidance. Claude Managed Agents (beta) follows the same split of result variants as the Messages API advisor tool. `claude-opus-5-6` returns redacted results, so every client surface shows this placeholder:

```json
[{"type": "redacted"}]
```

Your agent loses nothing, as it reads the complete advice server-side. If you want readable text on the event stream, choose an advisor with plaintext results, for example Claude Opus 4.8. Check the advisor tool's model compatibility table first, because certain agent models can be paired only with advisors that redact. Advisor models are not offered on Amazon Bedrock.